# Troubleshooting: A Response Arrives After an MCP Request Was Cancelled

**Applies to:** clients and servers implementing the Model Context Protocol (MCP) specification, version 2026-07-28.

**Symptom.** A client sends `notifications/cancelled`, the notification that asks for an in-progress request to be terminated. A response for that request shows up anyway.

**Likely causes.**

- *Network latency.* The cancellation can reach the server after processing has completed, and possibly after the response has already been sent.
- *The server was allowed to disregard it.* A server MAY ignore a cancellation in three cases: it does not know the referenced request, it has already finished processing, or the request cannot be cancelled.
- *The notification was invalid.* A malformed message, an unknown request ID and an already completed request all make a cancellation invalid, and invalid ones SHOULD be ignored.

**What to check on the client.** Confirm that `requestId` in the notification matches a request this client issued earlier. A client's cancellation MUST reference only its own previous requests, and only those believed to still be in progress. A request that finished on the server while the client was still waiting was a legitimate target.

**Fix on the client.** Discard the late response. The client SHOULD ignore any response to a cancelled request that arrives afterward.

**Fix on the server.** Let a late or unrecognized cancellation pass without treating it as a failure. This keeps notifications "fire and forget" and allows for races in asynchronous communication.

Client and server both MUST handle these race conditions gracefully.